**Per-block `try/except`: placement inside the `for` loop (Python)**

`try/except Exception as exc` belongs inside the iteration over `response.content`, around a single `tool_use` block (one tool request from Claude). A failing call then cannot deprive the other calls of results. Both branches append to the same list, which goes to the Claude API as one user message after the assistant turn. `run_tool` is the application's own dispatcher.

```python
tool_results = []
for block in response.content:
    if block.type == "tool_use":
        try:
            result = run_tool(block.name, block.input)
            tool_results.append({"type": "tool_result", "tool_use_id": block.id,
                                 "content": json.dumps(result)})
        except Exception as exc:
            tool_results.append({"type": "tool_result", "tool_use_id": block.id,
                                 "content": str(exc), "is_error": True})

messages.append({"role": "assistant", "content": response.content})
messages.append({"role": "user", "content": tool_results})
```